**If I tell the TRES Finance plugin "just pull balances," I'm still going to be asked which kind of collection I want, aren't I?**

Yes, that is how the balance-refresh example in the `tres-data-collection-commit` skill (anthropics/claude-plugins-community) plays out. The user opens with "Can you just pull balances for my Ethereum treasury wallets?", which already implies a mode. Claude presents both options anyway and marks the one that matches the wording:

```
What do you want to collect?
  1. Full data collection
  2. Balances only  ← fits "just pull balances"
```

The user then answers "Balances only." Full data collection brings in transaction history along with current balances, while balances only skips transactions.